**A helper that joins every enabled permission into one string**

In an invoice-reading tool, a utility function gathers all the permissions that the app has turned on and sends them in one sign-in request. It worked while the app had a single permission. After an admin enabled more, every attempt returns `invalid_scope`.

The tool uses Linked billing, a beta feature of Claude Platform OAuth that lets customers pay for Claude usage through their own Claude organization. Its deprecated scope, `org:billing_attribution`, must be the only scope in a pushed authorization request, the request to `auth.claude.com` that names the scopes. Pairing it with either `billing:attribution` or `offline_access` is refused.

The function should pick one of two values and never merge them:

```
org:billing_attribution
```

```
billing:attribution offline_access
```

The first gives the customer no token of their own. The second does, provided that the app has both scopes on and a default workspace.